**Endpoint for stopping a work item?**

*Adding a stop button to our internal admin tool. Claude Managed Agents, self-hosted environment. I have the work ID and the environment ID.*

Those two IDs identify the item. Send `POST /v1/environments/{id}/work/{work_id}/stop` with the `managed-agents-2026-04-01` beta header, or call the Python SDK:

```python
import anthropic

client = anthropic.Anthropic()
work_id = "..."
client.beta.environments.work.stop(work_id, environment_id="env_...")
```

From a terminal, the command is `ant beta:environments:work stop`. Whichever route you take, the call returns `work.state`.

Authenticate with `x-api-key`; this is a control-plane call, and the environment key isn't the credential for it. Host the admin tool away from the worker machine. Setting `ANTHROPIC_API_KEY` on the worker host would expose an organization-scoped credential to the agent's tool calls.